**Q: I uploaded a plugin ZIP to our Claude organization's marketplace last month and now have a fix. How do I ship it, and does it overwrite the old one?**

In a manual marketplace (one where you upload plugins instead of syncing from a repository) on a Team or Enterprise plan, upload a new ZIP file with the same plugin name. The name is the unique identifier, so uploading `legal` always updates `legal`. The upload is saved as a new version, which members get automatically unless it hasn't passed your organization's security scan or someone already chose a specific version. It doesn't overwrite anything: earlier versions remain, and members who can see the plugin can still open them and read their files.